`fallback` is the content block type through which a server-side fallback becomes visible in a Claude Messages API stream. One such block appears at each model boundary, and it is delivered whole, without `content_block_delta` events. Requests that send the `thinking-binding-controls-2026-08-01` beta header see a second effect: after a mid-stream fallback, the final `message_delta` event carries the `input_transformations` array again, this time with the serving model's entries.